A holding company has several Claude organizations under one parent. Its platform engineer maintains an event log and needs to capture the moment the group moved to being run from the top, instead of asking colleagues to recall it.

The Claude Compliance API reports that moment. In the response of `GET /v1/compliance/activities`, the activity type `parent_organization_centralized_management_enrolled` (the `ParentOrganizationCentralizedManagementEnrolled` object) records that a parent organization was enrolled in centralized management.

The activity includes an `actor` and a `parent_organization_id` string, which names the parent organization that was enrolled. His log can key the event on that ID. The fields `id`, `created_at` and `organization_id` are optional, and `organization_id` can also be null, so his parser should tolerate their absence.